**What a Claude for Education Account Provides**

Claude for Education is Claude used through an account that a university sponsors. The plan includes the following features for students.

*Models and capacity.* The account gives access to the newest, most advanced Claude models. Its usage limits are higher than those of individual plans, so a student can send more messages per day. During high-traffic periods, the account also receives priority access.

*Long documents.* The context window is the amount of material that Claude can take in within a conversation. Claude for Education has an enhanced context window, large enough that a student can upload hundreds of pages of text. That capacity suits the analysis of lengthy academic papers, research documents and datasets. Supported upload formats include PDF, DOCX, CSV, TXT and HTML, among others.

*Organized work.* The Projects feature lets a student create several related conversations and keep them organized together, with a shared knowledge base behind them. A student might keep one project for a chemistry course and another for a history seminar, each holding its own conversations and material.

*Local variation.* These features describe the plan in general, and one campus may differ from another. A university can customize certain features or apply policies of its own to the accounts it sponsors. A student who wants to know which rules hold at their institution, or who finds that a feature works differently than described here, should ask the university's IT department for its institution-specific guidelines.